`guardrail_trace` is an option on the Bedrock upstreams of the Claude apps gateway, introduced in Claude Code 2.1.314 on October 30, 2026. It logged which Amazon Bedrock guardrail filter fired on a request. The text that the filter matched was left out of the log, so the record identified the filter without repeating the content that set it off.